# Bank reconciliation in Claude Cowork

Reconciliation means checking that the transactions in one record, such as a bank statement, agree with those in another, such as a ledger. Claude Cowork can do this work across accounts. Given bank exports and ledger files, it matches transactions from one source to another, flags the discrepancies, and produces an annotated reconciliation report.

## What Cowork is and where it runs

Cowork is a workspace in Claude. It is available in the Claude Desktop app, and it is also reachable on web and mobile through remote sessions. Remote sessions depend on the plan, so a user should check their availability before counting on them.

A task started from the Claude Desktop app reaches local files through that app, while the app is open. Local access does not mean local processing: the files Claude uses are processed on Anthropic's servers.

## How the matching works

For a bank reconciliation, the two main inputs are the bank statements and the chart of accounts, which is the list of accounts that transactions are assigned to. Claude reads both from a folder and then cross-references every transaction against the source documents.

Because Claude handles the matching, the prompt does not need to describe the comparison step by step. It should state what the user wants back. There are three choices: a reconciliation report, correcting journal entries (bookkeeping entries that fix the discrepancies), or both. A bookkeeper closing January 2024 might name the month, mention the checking account export and the current chart of accounts, ask Claude to flag anything that does not line up, and request journal entries for any discrepancies.